When the first move belongs to your own code, which calls Anthropic's API to fetch records of events that have already happened in a Claude Enterprise organization, the feature in use is the Compliance API. The organization is the caller and Anthropic is the party that responds. A team that would rather receive each transcript as it arrives has a push-based alternative to polling: Inference hooks with a server that archives the transcript and always returns `allow`.